Claude Cowork, Anthropic's desktop application, reads local files only in folders that the user has explicitly granted access to from inside the application. That access is scoped per user, in the same way modern desktop applications handle file permissions on macOS and Windows. Cowork does not index the user's drive in the background, according to the CIO FAQ in Anthropic's Claude for legal adoption roadmap.